**Q: I picked a four-slide profile. Will fsi-strip-profile hand me the whole deck in one go?**

No. The fsi-strip-profile skill in Anthropic's investment-banking plugin (anthropics/financial-services) marks it as critical that slides are created one at a time, with your approval between them. For each slide, Claude is told to create only that slide with PptxGenJS, the JavaScript library the skill uses to build slides. After checking a rendered image of it, Claude is to show you that image with a download link. The instruction is then to stop and wait for your explicit approval, and not to start the next slide until you confirm.